An agent loop that looks up a handler by tool name needs that name to be a real one. The Claude API can guarantee that the `name` in a `tool_use` block refers either to a tool supplied in the request or to a server tool, as long as the stop reason is `tool_use`. The guarantee is part of strict tool use, the feature enabled by `strict: true`, alongside the promise that `input` follows `input_schema`.